**Three agents for a coding workflow in Claude Managed Agents: does each one need its own `multiagent` setting?**

Only the lead does. In this beta feature, a code-change team can be three separate `client.beta.agents.create(...)` calls in the Python SDK: a "Concurrency reviewer" and a "Test writer", both on `claude-sonnet-5-6`, and an "Engineering lead" on `claude-opus-5-6`. The two specialists are created without a `multiagent` argument. The lead carries it and points at them by the IDs that their create calls returned:

```python
# reviewer and test_writer: results of the two earlier create calls
lead = client.beta.agents.create(
    name="Engineering lead",
    model="claude-opus-5-6",
    # description, system and tools omitted here
    multiagent={"type": "multiagent_20261001",
                "subagents": {"type": "enabled",
                              "predefined_agents": [reviewer.id, test_writer.id, {"type": "self"}],
                              "inline_agents": {"type": "disabled"}},
                "workflows": {"type": "enabled", "predefined_agents": [reviewer.id],
                              "inline_agents": {"type": "disabled"}}},
)
```

The SDK adds the `managed-agents-2026-04-01` beta header to these calls automatically.